**How the "All connectors" row treats new connectors in Claude Enterprise**

The "All connectors" row of a Claude Enterprise custom role determines what happens when the organization adds a connector after the role exists. If the row is set to "Always allow," "Needs approval," or "Blocked," the role covers the new connector at that same level automatically. If the row is set to "Custom," the role treats the new connector as "Blocked" until an admin sets a level for it.